Claude Docs lets an outside person who was invited to a doc by email ask their own Claude to work on it, limited to the access that person was given. Whatever their Claude reads becomes part of a chat in the invitee's account, and Claude may save short facts from it to their memory. Team and Enterprise Owners have no separate setting for this behavior. Turning off Email invitations outside your organization blocks the invited people and their Claude alike from opening the doc.